**If we remove someone from our Claude Enterprise organization, do their projects vanish for everyone else?**

It depends on the visibility settings of each project, so the outcome can differ from one project to the next. This holds for both Claude Team and Claude Enterprise organizations.

A project set to private cannot be accessed by other members once the user has been removed. A project that was shared with the entire organization appears under the "Team" tab, where remaining members can view or edit it according to their permissions. One shared only with specific users shows up under "Shared with me" for those users.